Co-development between Anthropic and the investment firm Millennium meant working side by side. In August 2026, Anthropic reported that its research and applied AI teams were working next to Millennium's risk experts, who were doing the building, inside Millennium's AI lab. The product of that arrangement was Millennium's digital risk analyst, a Claude-based AI teammate supervised by the firm's risk managers.